Tool use in the Claude API serves as the bridge between natural-language requests and the existing systems that fulfill them. Those systems include databases, internal APIs and filesystems. The developer specifies which operations are available and what shape their inputs and outputs take. Claude chooses which operation to call based on the conversation, and for a client-executed tool the application runs it against the system and returns the result.